Two engineers at a weather-alerts service run the same Claude API script with `2> errors.log`. After a failed request, one log contains the explanation. The other holds only the method, URL and status, and the explanation appeared on screen.

Different versions of the Anthropic CLI would explain it. When an `ant` request fails, the method, URL and status go to stderr. From `ant` 2.17.0 the error message goes to stderr as well. Before 2.17.0 it went to stdout.

This failing call shows which behavior a machine has:

```sh
ant beta:agents retrieve --agent-id bogus --transform-error error.message -r 2> errors.log
```

On 2.17.0 or later the message ends up in `errors.log`. To upgrade the older machine on Linux, WSL or macOS, they can run the installer again: `curl -fsSL https://platform.claude.com/install/ant.sh | sh`.